**Can Claude send an Authorization header when it fetches a URL in Claude Desktop?**

*I run Claude Desktop on third-party (3P) and want Claude to pull a page that needs a token. Can the model attach headers, and how would I spot its requests in our web server logs?*

No. Web Fetch, the built-in Claude Desktop tool that retrieves the contents of a specific URL, takes only the target URL from the model. The model cannot set headers, a request body, or credentials. In the Claude tab, the fetch runs in the Claude Desktop main process on the user's device. To find the requests in your logs, look at the `User-Agent`: each request carries the app's own browser-style header, which includes `Claude/<app version>`.